**Q: Beyond tables, where does the BigQuery REST API keep things like stored procedures, BQML models and row-level security?**

Each has its own path, according to the endpoint reference in the bigquery plugin of `anthropics/claude-tag-plugins`. In these paths `{p}` is the project and `{d}` the dataset.

Routines, meaning UDFs (user-defined functions) and stored procedures, live at `/projects/{p}/datasets/{d}/routines`, which takes `GET` and `POST`. A single routine at `/routines/{r}` takes `GET`, `PUT` and `DELETE`.

BQML models live at `/projects/{p}/datasets/{d}/models`, which takes `GET`. A single model at `/models/{m}` takes `GET`, `PATCH` and `DELETE`.

Row-level security policies hang off an individual table `{t}`, and `GET /projects/{p}/datasets/{d}/tables/{t}/rowAccessPolicies` returns them.